**Q: Is there a talk where CodeRabbit explains how it coordinates coding agents on Claude? Who gives it?**

Yes. "Plan First, Ship Faster: How CodeRabbit Built Agent Orchestration on Claude" is an on-demand webinar on claude.com. David Loker, VP of AI at CodeRabbit, shows how the company's orchestration system works and what builders can learn from its architecture. That system is a layer built on Claude that turns vague requirements into structured, reviewable plans before coding agents start executing. Two people from Anthropic are listed as featured speakers alongside Loker: Brittney Tong (Growth GTM) and Ethan Dixon (Applied AI).